**Can I send a pull request to MCP Inspector or one of the reference servers?**

No. Among the Model Context Protocol (MCP) SDKs and tools, Inspector and the reference servers accept issues only. If you have hit a bug in one of them, open an issue in that project's repository in the `modelcontextprotocol` GitHub organization and describe the problem there.

For other MCP SDKs and tools, the route to a pull request is to read the repository's contributing guide, pick or open an issue, and then submit the code. Every repository makes its own rules, so check the guide before you start.